**Why the feedback dialog won't open in Claude Code**

A feedback command in Claude Code can answer with a line of text and no dialog when product feedback is off. Feedback may be off because an organization has a policy against sending product feedback from Claude Code, or because the feedback service previously refused one of your reports. Either cause leads to the same reply, which for the `/feedback` command begins:

```text
/feedback is disabled by your organization's policy.
```